**The Claude Tag checklist**

The checklist is a live task list that Claude Tag posts as its first reply to a longer task in Slack. Claude edits that one message in place as it works through the items. Since Slack sends no notification when a message is edited, the thread can look frozen even while the list is moving. To check progress, open the thread: items checked off since your last look mean the work is advancing. A quiet thread usually indicates that Claude is mid-task, not stuck.